The mail relay at a ferry operator presents a certificate from an in-house authority, and the crew-rostering agents' server doesn't trust it yet. Self-hosted Claude Managed Agents runs there on Docker Compose, and `.env` has no `SSL_CERT_FILE` line, so this is the first custom certificate authority.

1. Save the certificate as `ca.pem` beside `docker-compose.yml`.
2. Run `chmod go+r ca.pem`.
3. Uncomment the mount to `/etc/cma-server/ca.pem` in `docker-compose.yml`. If the `cma-server` service has its own `volumes:` list, add the mount there too.
4. Set `SSL_CERT_FILE=/etc/cma-server/ca.pem` in `.env`.
5. Restart with `docker compose up -d --force-recreate cma-server`.

The developer also adds a line to the upgrade checklist. At each upgrade, `ca.pem` has to be copied and the `docker-compose.yml` edits repeated before the new stack starts.